**Reviewing a sandbox before untrusted code runs in it**

A security review of an agent container that you operate has two parts. The first covers what Anthropic would manage in a `cloud` environment and you now own: lifecycle, a non-root user, a read-only root filesystem, dropped capabilities, and the VPC or firewall rules that define egress. The second covers web access that never passes through your network, since Anthropic's servers execute `web_search` and `web_fetch` regardless of environment type. Disable those tools or set per-tool `allowed_domains` / `blocked_domains`. This division of duties applies to Claude Managed Agents (beta) environments of type `self_hosted`.